Notes inherited from a previous engineer on an escape-room hint bot list three handy tricks: validate saved conversations quickly, generate one landing page for all experiments, and display results from an older test rig. The new owner finds only `build-report-lite.mjs` in the claude-api skill's `shared/evals/report/` folder.

All three tricks are features of the full viewer, `build-report.mjs`, used in `/claude-api hillclimb` runs:

- `build-report.mjs <flow> --check` flags common trace-format mistakes without rendering.
- `build-report.mjs --index .claude/hillclimb/` writes an `index.html` linking every child flow's report.
- A run directory of a different shape is rendered through a small adapter handed to `render()`.

With the lite builder, the new owner gets a summary table, per-case rows with the primary metric per round, links to trace files and `trajectory/scores.tsv`. A trace can still be spot-checked by opening a linked file and confirming it is a JSON list of `{role, content}` turns.